**Extended thinking: supported model list?**

Extended thinking, which you request with `thinking.type: "enabled"`, is accepted on two groups only: Claude 4.6 and earlier models, and Claude Mythos Preview. Any Claude API model outside those groups doesn't accept the setting, so check your target model before reusing older request code.

Don't confuse it with adaptive thinking, which is a different value of the same field: `thinking={"type": "adaptive"}`. The difference matters for prompt cache pre-warming, where a `max_tokens: 0` request writes the cache before real traffic arrives. Adaptive settings can be sent in that request. `thinking.type: "enabled"` can't, because combining it with `max_tokens: 0` is an `invalid_request_error`.